IDC Quanta is an AI-powered technology intelligence platform from IDC Research (IDC). Through it, customers reach IDC's proprietary forecasts, market data and research. When used in Claude, IDC Quanta enables four kinds of work: benchmarking performance, sizing markets, choosing vendors and shaping strategy. A customer describes the question at hand, and Claude answers it using IDC's intelligence.